Comparing a service's code with a separate repo that holds its documentation does not require two Claude Managed Agents (beta) sessions. A single session supports multiple GitHub repositories, all cloned into the same container during initialization. To get this, list every repo separately when calling `sessions.create`, giving each its own `github_repository` object in the `resources` array. In TypeScript:

```ts
const session = await client.beta.sessions.create({
  agent: agent.id,
  environment_id: envId,
  resources: [
    { type: 'github_repository', url: 'https://github.com/owner/service', authorization_token: process.env.GITHUB_TOKEN },
    { type: 'github_repository', url: 'https://github.com/owner/docs', authorization_token: process.env.GITHUB_TOKEN },
  ],
});
```